**Flashcards: Claude Enterprise MCP tunnels**

These cards cover the feature that makes a private Model Context Protocol (MCP) server available in claude.ai as a custom connector.

**Front:** Which roles count as an Owner, and what do they see once Anthropic grants access?
**Back:** Owner and Primary Owner. They see **Tunnels** in **Organization settings**.

**Front:** Which organizations see **Tunnels** without having been granted access?
**Back:** Those in the claude.ai research preview. They must still ask for access before they upgrade.

**Front:** Name three signs that a tunnel is a research preview tunnel.
**Back:** Its page carries a **Beta** badge, it shows **Beta token**, or it lacks a **Connect tokens** section.

**Front:** What is an install, and what does a typical one run?
**Back:** One deployment of the tunnel stack in a cluster or on a host. It typically runs `tunnel-client` (tunnel client), `mcp-proxy` (proxy) and `setup` (setup component), from images that Anthropic publishes.

**Front:** Helm or Docker Compose?
**Back:** Helm for Kubernetes, Docker Compose for a Linux host.

**Front:** Which two things does `setup` create?
**Back:** The proxy's server certificate and the certificate authority (CA) that signs it.

**Front:** What does `setup` do with the setup token, and why?
**Back:** It adds the CA to the tunnel, which lets Anthropic verify the proxy's certificate.

**Front:** The tunnel domain is `abc123.tunnel.anthropic.com`, the route name is `docs`, and the server's path is `/mcp`. What is the connector URL?
**Back:** `https://docs.abc123.tunnel.anthropic.com/mcp`, because a route name becomes a subdomain of the tunnel domain.